**Q: I thought the Claude Code status line always needed a separate script file. That feels like a lot for one short line of text. Is it really required?**

A file isn't required. The `command` field of the `statusLine` setting runs in a shell, so you can write the command inline in your settings. This example pipes the JSON session data that Claude Code sends on stdin through `jq`, a command-line JSON parser, and shows the model name and the context percentage:

```json
{
  "statusLine": {
    "type": "command",
    "command": "jq -r '\"[\\(.model.display_name)] \\(.context_window.used_percentage // 0)% context\"'"
  }
}
```

The escaped quotes and doubled backslashes are there because the command lives inside a JSON string. You may need to install `jq` first. The `// 0` part supplies a fallback if the percentage is null.